Health features in Claude for Android begin with a question, such as "How active have I been this week?" Claude then requests access through Health Connect, Android's health data platform, if access hasn't already been granted. The user reviews the permission prompt and selects which data types to share, and Claude analyzes them and returns insights, often with charts. Claude is not a medical device and cannot provide medical guidance, so always consult a licensed professional. The beta is limited to US users on Pro, Max, and Ultra plans running Android 14 or later.